A backend developer at a logistics firm runs Claude Code through Amazon Bedrock with Claude Sonnet 4.6. Her terminal stops to ask before nearly every edit, while a colleague's session works through a refactor without routine prompts.

What the colleague has is auto mode, the permission mode in which a classifier model reviews actions in place of the person. It is available by default on Amazon Bedrock, Google Cloud's Agent Platform, Microsoft Foundry, and signed-in Claude apps gateway sessions, with Claude Opus 4.6 or later, Sonnet 4.6 or later, Haiku 5.5, and the Fable models.

The Claude Code version matters on those providers. Opus 4.6 and Sonnet 4.6 need v2.1.328 or later, and Haiku 5.5 needs v2.1.293 or later. Her older install starts interactive sessions in Manual mode, so she should update Claude Code. Auto mode cuts prompts but does not guarantee safety.